An organization that keeps its design system in a plugin can let Claude use it in Design and Slides on Claude Desktop on 3P (third-party mode). The administrator writes the plugin as `name@marketplace` and puts the preferred default first in a list of strings. That list is the key `artifactsDesignSystemPlugins`, labeled "Design systems" and supported since version 5.11492.0. It takes effect only once `artifactsEnabled` is on along with `artifactsDesignEnabled`, `artifactsSlidesEnabled`, or both.